The Usage and Cost API, a legacy Claude Platform API, belongs to the Admin API, so its endpoints require Admin API credentials. Three kinds are accepted: a Console Admin API key (`sk-ant-admin01-...`), an access token with the `org:admin` scope, and a personal or service account key scoped to the organization. This call sends an Admin API key in the `x-api-key` header:

```bash
curl "https://api.anthropic.com/v1/organizations/usage_report/messages?\
starting_at=2025-01-01T00:00:00Z&\
ending_at=2025-01-08T00:00:00Z&\
group_by[]=model&\
bucket_width=1d" \
  -H "anthropic-version: 2026-10-21" \
  -H "x-api-key: $ANTHROPIC_ADMIN_KEY"
```